**Q: TRES Rollup Breakdown export came back empty. Why?**

The likely cause is a missing `identifier_In` filter. According to the tres-report-create skill in the TRES Finance plugin for Claude Code, the `ROLLUP_BREAKDOWN` report is triggered through the `transaction` GraphQL query and requires `identifier_In: [String]`, which holds the rollup parent hashes you want decomposed. Leave that parameter out and the report is empty. Add it to the `transaction` call alongside the usual export parameters (`exportFormat`, `exportName`, `currency`, `outputFormat`), pass it as a variable, and declare it as `[String]`, since the skill warns that `[ID]` is the wrong type for it.